To verify where a Zoom Team Chat integration should send authorization and token requests, a developer can compare its configuration with two addresses. Token requests go to `https://zoom.us/oauth/token`, while the authorization step uses `https://zoom.us/oauth/authorize`. Both values come from the "Confirm OAuth Endpoints" step of the Team Chat 5-Minute Preflight Runbook, part of the Zoom plugin for Claude in the anthropics/knowledge-work-plugins repository.